`left_click` is the driver method that performs a click for Claude's browser use tool, using the beta toolset class in the Python or TypeScript SDK. It receives `BetaBrowserLeftClickInput`, which has `target` and `tab_id`. The method returns nothing: `None` in Python, `Promise<void>` in TypeScript. The model, for example `claude-opus-5-6`, then reads the text "Clicked." In the code, `self.backend` is your browser automation wrapper.

```python
def left_click(
    self, context: BetaToolsetCallContext, input: BetaBrowserLeftClickInput
) -> None:
    self.backend.click(input.target, input.tab_id)
```